# Choosing a permission option in the TypeScript Agent SDK

Five fields of the `Options` object passed to `query()` affect which tool calls run. Pick by goal.

**To skip approval for a tool, use `allowedTools`** (`string[]`, default `[]`). Listed tools are auto-approved, apart from calls that still need approval. The list doesn't restrict anything, since Claude can still call the session's other tools. Naming one of the task-tracking tools here also opts the session in to them.

**To block a tool, use `disallowedTools`** (`string[]`, default `[]`). A bare name like `"Bash"` takes the tool out of Claude's context. A scoped rule like `"Bash(rm *)"` keeps the tool and denies matching calls, for the command as written, in every permission mode, `bypassPermissions` included.

**To decide in code, use `canUseTool`.** This custom permission function runs only when the permission flow falls through to a prompt. Calls auto-approved by `allowedTools`, allow rules or `permissionMode` never reach it. An allow rule doesn't pre-approve the actions that no mode auto-approves.

**To ask a person when auto mode's safety check is unavailable, use `askWhenAutoModeCannotCheck: true`** (default `false`, Agent SDK v0.3.339 or later). Calls go to `canUseTool` instead of being denied. Enable it only when a person answers the callback, because an allowed call runs unchecked. Claude Code still denies some calls itself, such as when the check times out, and denies all of them if the session loads any custom auto mode block rule.

**To switch into `bypassPermissions` later, use `allowDangerouslySkipPermissions`** (default `false`). A session that started in another permission mode needs it before `setPermissionMode()` can make that switch.